## `configured to send to` in the Telemetry row

`configured to send to`, shown in the **Telemetry** row of `/status` in Claude Code, doesn't prove that the organization's OpenTelemetry collector accepted the data. A session that doesn't use the organization's connection (the **Connection** settings in the Enterprise Admin Console) has no token to reuse. Some such sessions still send to the collector, and a collector that requires a token refuses their data while the row reads the same. Administrators should check at the collector that the data arrives.